**`e.props.isCollapsed` in a Claude Code mod**

`e.props.isCollapsed` tells a Claude Code mod's `ui.render` hook whether the user has collapsed the band, the area above the terminal prompt where mods draw. `ui.render` is the event Claude Code fires when it is about to draw a place a mod can draw in, and the hook keeps running while the band is collapsed. A mod reads the value to show content somewhere else only during that time. `isCollapsed` requires Claude Code v2.1.321 or later.